**Leaving Claude Opus 4.5: Opus 5.6 or Opus 5.5?**

*I see two replacements named for the deprecated Claude Opus 4.5. Are they interchangeable, or is one the default? I'd like to pick once and be done.*

One is the default. Move from `claude-opus-4-5-20251101` to Claude Opus 5.6, model ID `claude-opus-5-6`.

Claude Opus 5.5 (`claude-opus-5-5`) is the fallback for one specific case. Claude Opus 5.6 comes with a data retention requirement, and an organization that can't meet that requirement should move to Claude Opus 5.5 instead. The decision therefore comes down to a single check: if your organization can meet the Opus 5.6 data retention requirement, choose 5.6, and if it can't, choose 5.5. Either way, finish before Claude Opus 4.5 retires on the Claude API on January 22, 2027.